A team that runs the same Claude request body on several platforms may see it succeed everywhere except Amazon Bedrock (`bedrock-runtime`), which answers with a 400 error. If the body has `cache_control` at its top level, that field is enough to cause the rejection. On the other platforms it tells the system to pick the last cacheable block as the end of the cached prefix, a feature named automatic caching. For `bedrock-runtime`, the fix is to remove the field and place explicit cache breakpoints on content blocks.